**Code walkthrough: a Python helper that builds the handoff request**

This helper works on plain dictionaries for Claude API requests that enable Resumable Messages. The feature is a beta, sent with the header `resumption-2026-10-08` and covered by your agreement with Anthropic (the Commercial Terms of Service, for example) and the Beta Services section of the Service Specific Terms.

```python
def build_retry(request, stop_details, other_model, messages):
    info = stop_details["resumption"]
    if info["type"] != "available_on_other_model":
        return None  # "unavailable": no handoff
    retry = dict(request)
    retry["resumption"] = {**request.get("resumption", {}), "token": info["token"]}
    retry["model"] = other_model
    retry.pop("fallbacks", None)
    retry["messages"] = messages
    return retry
```

The first check reads the verdict on whether another model can take the turn. The remaining lines set `resumption.token`, switch `model`, remove `fallbacks` and install the caller's `messages`.

The caller keeps four duties:

- Never execute tool calls from the refused response, whichever value the helper returns.
- Send the retry within 5 minutes.
- Pass an `other_model` that a fallback credit retry allows. The helper doesn't verify this.
- On a message thread, supply the full conversation, in a new create request or without `thread`.

Before enabling the feature, confirm that your model supports it. The Opus choices are `claude-opus-5-6`, `claude-opus-5-5`, `claude-opus-5` and `claude-opus-4-8`. Sonnet has `claude-sonnet-5-6`, `claude-sonnet-5-5` and `claude-sonnet-5`, and Haiku has `claude-haiku-5-5`. Also supported are `claude-fable-5-2`, `claude-fable-5-1`, `claude-fable-5`, `claude-mythos-5-2`, `claude-mythos-5-1` and `claude-mythos-5`.